Imagine a neatly engineered test harness for a Claude app whose examples miss the cases the developer worries about, or whose scores track the wrong quality. Its tidy structure counts for little. A simple script does the job better if the developer reviews the inputs and finds them relevant, then reviews the grades and finds that they measure what matters. This priority of owner agreement over format shapes how `/claude-api build-eval`, in the `claude-api` skill, builds an eval.